**How to Report a Security Flaw in anthropics/claude-code-action**

These steps follow the security policy (SECURITY.md) of Claude Code Action, the Claude Code action for GitHub pull requests and issues that answers questions and implements code changes.

1. **Know who receives the report.** The GitHub repository anthropics/claude-code-action is maintained by Anthropic, and the security policy in it is Anthropic's.

2. **Validate the finding.** Anthropic's request covers "any validated vulnerability in this functionality," meaning the functionality of the action.

3. **Look up the bounty guidelines.** SECURITY.md has a part titled "Anthropic Bug Bounty," which says that the Bug Bounty Program Guidelines are defined on Anthropic's HackerOne program page. That page is at `https://hackerone.com/anthropic`.

4. **Submit through HackerOne.** Anthropic manages its security program on HackerOne and asks that the report be filed through HackerOne's submission form, found at `https://hackerone.com/4f1f16ba-10d3-4d09-9ecc-c721aad90f24/embedded_submissions/new`.

Two separate HackerOne addresses appear in these steps, and each has its own purpose. The program page at hackerone.com/anthropic is where Anthropic defines the guidelines for its bug bounty. The longer address, ending in `embedded_submissions/new`, is the form through which a validated vulnerability in Claude Code Action is reported.